A shopkeeper whose first language is not English, Hindi, Kannada, or Malayalam has a pending property dispute and asks a relative whether any service will explain court orders in her own tongue. Adalat AI's WhatsApp case information helpline, which uses Claude to summarize and translate court orders, supported those four languages when Anthropic published its Adalat AI case study. The case study says the legal-tech nonprofit planned to expand language support to 10 or more Indian languages and to deepen its integrations with state court systems. Both were stated plans rather than finished work, and the case study does not list which languages would be added. Language matters because court orders are often long and written in formal English legal jargon that non-lawyers struggle to read.